Asking for the tool by name in the user message is how Python code replaces a forced weather lookup on Claude Opus 5.6, which rejects `tool_choice` types `tool` and `any`.

```python
client.messages.create(
    model="claude-opus-5-6",
    max_tokens=1024,
    # turn on strict tool use
    tools=[{**tool, "strict": True} for tool in tools],
    tool_choice={"type": "auto"},
    messages=[{"role": "user", "content": "What is the weather in Paris? Use the get_weather tool."}],
)
```

Check the tool list before copying the blanket `"strict": True`. Only a custom tool with an `input_schema` inside the JSON Schema limitations should get the flag. For instance, each object in the schema has to set `additionalProperties: false`.